After a week of reading the agent's comments on support issues in Linear, Grace, a customer support lead, has changed its definition file and wants the change to take effect.

In the Linear × Claude Managed Agents quickstart (anthropics/claude-quickstarts, `managed-agents/linear`), the agent is defined in `agents/linear-assistant.md`. After editing that file, she runs the `ant` CLI's apply command bare, with no directories named:

```bash
ant apply --yes
```

This publishes her edit as a new agent version. The `--yes` flag skips the confirmation prompt, which the project's `CLAUDE.md` calls for because Claude has no terminal to answer it. The command needs `ant auth login` or an exported `ANTHROPIC_API_KEY`, since it does not read `.env`.